**Q: Looking at the Egnyte MCP server for Claude, my read is that links and comments each get a create tool, a get tool and a list tool. Accurate?**

Yes, the Claude marketplace listing for Egnyte shows three tools for each. The link tools are `create_link`, `get_link_details` and `list_links`. The comment tools are `create_comment`, `get_comment` and `list_comments`. One naming difference is worth remembering: the get tool for links ends in `_details`, while the one for comments is simply `get_comment`. Together these six make up a quarter of the 24 tools that the listing shows for the Egnyte MCP server.